**Think of `url_policy` as a firewall for Claude's browser, right? Every bit of traffic passes through it?**

It's much narrower than a firewall. The URL policy is something you write and pass to the beta browser toolset class as `url_policy` (Python) or `urlPolicy` (TypeScript). The SDK calls it at one moment only: before each `navigate` call to a URL. Three kinds of traffic never reach it:

- requests that a page makes on its own,
- pages opened by a link Claude clicks,
- pages reached through a redirect.

The same goes for a page that opens any other way than `navigate`. To cover those cases, intercept requests in your driver, the code that operates the browser.